`cache_creation_input_tokens` and `cache_read_input_tokens`, the two cache-specific fields in the Claude API's `usage` object, map to different prices. The creation field counts tokens written to the prompt cache during the request, paid for at a write premium of about 1.25×. The read field counts tokens served from the cache, which cost a reduced price. That read price differs by model, so no single figure holds for all Claude models.